One page is the default size of the artwork: a highly visual, design-forward PDF or PNG, with additional pages made only if the user asks for them. The piece generally relies on repeating patterns and perfect shapes and aims at museum or magazine quality, using the written design philosophy as its foundation. Claude receives these directions from the canvas-design skill in the GitHub repository anthropics/skills, published by Anthropic.